A build that was answered with a running result may crash minutes later, and Claude needs to learn that the call ended in an error. The Claude Messages API's async tools feature gives a `tool_result` block two equivalent ways to say so, though never both on one block. One is `is_error: true`. The other is setting `status` to `"failed"`, with non-empty text in `content`.